**Claude Tag: common questions**

**I want Claude inside our Slack channels. What is that product called?**
It is called Claude Tag. Claude Tag integrates with Slack and brings Claude into the channels your team uses.

**What do I type to reach it?**
Type `@Claude`. That is the handle under which Claude Tag operates in a channel.

**Is the `@Claude` in our channel my own personal assistant identity?**
Claude Tag runs `@Claude` as the shared identity of your organization. The `@Claude` you tag is the organization's, shared with your colleagues.

**Who determines what `@Claude` has access to?**
Admins do. Access in Claude Tag is admin-configured, so a question about what `@Claude` can reach belongs with your organization's admins.

**Must I be an admin to give it work?**
No. Configuring access is an admin matter, but assigning tasks is open to anyone in the channel: tag `@Claude` into a thread and tell it what the task is.

**Which plans include it?**
You can use Claude Tag on the Team plan and on the Enterprise plan.

**Where are the instructions?**
Look on claude.com, which hosts the Claude Tag documentation for both setup and everyday use. The product page has its own address, https://claude.com/product/tag.